Release status for workload authorization grants (WAG) is beta on the Claude API. WAG is the Claude Managed Agents feature through which an agent calls an OAuth-protected MCP server under its own identity. HTTP requests carry the Managed Agents beta header:

```
anthropic-beta: managed-agents-2026-04-01
```

The header alone does not open the feature. Availability is by request, so an organization first submits the form at https://claude.com/form/workload-authorization-grants and needs that access before using WAG.